A fitness coach approved the opening clip of a multi-part promo because the presenter's voice was exactly what she wanted. She now needs that same voice in every part that follows.

The next step in the QuickDesign skill's UGC video pipeline, from the quickdesign plugin in anthropics/claude-plugins-community, is to extract Segment 1's audio for voice continuity:

```bash
quickdesign video extract-audio <seg1.mp4> -o <seg1-audio.mp3>
```

A raw ffmpeg fallback is also given:

```bash
ffmpeg -y -i <seg1.mp4> -vn -acodec libmp3lame -q:a 2 <seg1-audio.mp3>
```

The resulting MP3 is passed to later segments as `--reference-audio`. The pipeline warns that without this reference, Seedance 2.0 R2V, its reference-to-video model, picks a different voice per call, and the cuts sound like 2-3 different people. Extraction is mandatory whenever there is more than one segment. Single-segment videos skip it.